**Q: Zoom chatbot message card: title goes in `content.head`, blocks go in `content.body`, right?**

Yes. A message card is the card-like JSON structure that Zoom Team Chat Chatbot API messages use, and the team-chat skill in the partner-built Zoom plugin for Claude describes its high-level shape as two parts under `content`.

`content.head` carries the title, plus a subhead if you want one; the subhead is optional. `content.body` is an array of blocks, so it holds a list of items such as text, key/value rows, buttons, and images or links. The plugin is in Anthropic's knowledge-work-plugins repository on GitHub, under `partner-built/zoom-plugin`.